**My self-hosted agent's files aren't landing in `/workspace`. Isn't that where the worker puts everything?**

Not unless you tell it to. In Claude Managed Agents (beta), the worker is the process that claims sessions from your `self_hosted` environment's queue and runs their tools. It uses the current directory as its working directory by default. `/workspace` shows up often because Anthropic's self-hosted samples use it, and because Anthropic's cloud sandboxes keep skills and repositories there.

To choose the directory, pass `--workdir` to the `ant` CLI worker, or set `workdir` in the SDK (`Workdir` in Go). With the CLI flag, the directory has to exist before the worker starts:

```bash
ant beta:worker poll --workdir /workspace
```